**Our traffic is tiny. Can we forget about limits?** Honestly, our internal tool on Claude Managed Agents does maybe 20 creates and 100 reads in a busy minute. I told finance there's nothing that could cap us. Was I wrong?

Partly. You are far below the two endpoint limits of Claude Managed Agents (beta): 300 requests per minute for create endpoints such as agents, sessions and environments, and 1,200 per minute for read endpoints such as retrieve, list and stream, each per organization. Being under them grants no exemption from anything else, though. Your organization's spend limits still apply, and so do the rate limits tied to its usage tier. Check both of those before repeating the promise to finance.